**Comparison: `klaviyo-api-readonly` and `klaviyo-deliverability`**

Both of these skills belong to Klaviyo Skills – Automations.app, a plugin that appears in the Claude plugin marketplace (claude.com/marketplace/plugins) with an option to add it to Claude. According to the listing, the plugin has 12 Klaviyo skills for "ecommerce flows, audiences, consent, email and SMS, signup forms, campaign testing, reporting, deliverability, and read-only API planning." The two skills compared here answer to the last two items in that list.

| | `klaviyo-api-readonly` | `klaviyo-deliverability` |
|---|---|---|
| Action | Design or review | Diagnose |
| Subject | Authorized read-only Klaviyo data access | Changes in Klaviyo email delivery and engagement |
| What it uses | Current API revisions, minimal scopes, cursor pagination and rate limits | Redacted reports, branded sending-domain status, suppression and complaint signals |

The API skill concerns how Klaviyo data is reached. It can be applied to design access or to review it, and in either case the access in question is authorized and limited to reading. Its four considerations are technical ones: which API revision is current, how few scopes are needed, how results are paged through with a cursor, and what rate limits apply.

The deliverability skill concerns email performance. It starts from a change in delivery or engagement and diagnoses it by examining reports that have been redacted, the status of the branded sending domain, and signals about suppression and complaints.

A developer planning to read Klaviyo data has a task that matches the first description. A marketer trying to understand a shift in email engagement has one that matches the second.